A market research startup runs Claude agents over thousands of survey responses each night. The bill is climbing, and some runs finish after the morning deadline. The developer has been trimming prompts by guesswork without knowing which change saves the most.

Claude Platform's cost optimization page addresses both problems:

```
https://platform.claude.com/docs/en/about-claude/models/optimizing-for-cost-and-intelligence.md
```

For spending, it covers measured cost levers, savings from caching and from batches, and cost-per-task comparisons across effort settings and models. It also covers budget controls and guidance on using multiple models. Those measurements and comparisons give the developer evidence for deciding what to change first. For the deadline, the page explains how to tell the model that time matters and how to show it the elapsed time. The URL ends in `.md`, so `curl` or a web fetch tool returns it as Markdown.